**Q: Two teammates at my company are happy to sponsor me as an MCP Member, but someone said they can't both be from the same employer. Why would that matter?**

That person is right. In the Model Context Protocol project, SEP-2148, "MCP Contributor Ladder" (created 2026-01-15, status Final), requires sponsors from different organizations, and the Member nomination checklist asks for 2 or more different organizations among the sponsors. The rule has three purposes. It prevents organizational capture of the contributor base. It ensures that contributors are recognized beyond their own employer. It also keeps diverse perspectives in advancement decisions. Two sponsors from one company would not satisfy it, so you need a sponsor from another organization. SEP-2148 is preserved as accepted, without later changes.